**Questions and answers: components and paths in a Claude Code `plugin.json`**

*Which components does the manifest declare?*
In a Claude Code plugin, `plugin.json` in the `.claude-plugin/` directory is the manifest. Besides the plugin's metadata and the `userConfig` values that users are prompted for, it declares components of two kinds: those defined inline and those kept outside their default location.

*Can one key mix file-based and inline definitions?*
The `commands` key can. As an object, it maps each command name to a definition that uses either `source` for a file or `content` for inline text:

```json
"commands": {
  "status": {
    "source": "./commands/status.md",
    "description": "Show the current deployment status"
  },
  "about": {
    "content": "Explain what the deploy-tools plugin provides.",
    "description": "Describe this plugin"
  }
}
```

*What do path values look like for other components?*
Examples with arrays are `"skills": ["./extra-skills/"]` and `"agents": ["./agents/reviewer.md"]`. Examples with single strings are `"hooks": "./config/extra-hooks.json"`, `"lspServers": "./.lsp.json"`, and `"outputStyles": "./styles/"`. Themes and monitors are nested: `"experimental": {"themes": "./themes/", "monitors": "./config/monitors.json"}`.

*What happens if a path is wrong?*
Every referenced path must be present in the plugin directory for validation to pass. `claude plugin validate` returns `Validation failed` for a missing path and for one that leads outside the plugin root. Claude Code raises the same problem when it loads the plugin.

*What else produces that result?*
A type mismatch does, and so does an unknown key inside a `userConfig` option, a `channels` entry, an `lspServers` config, or a `monitors` entry.